**Q: Claude beta Messages API: what is the shape of the "clear at least" input-token object, and what is the lowest number it accepts?**

The object is named `BetaInputTokensClearAtLeast`, and it has two fields. The first, `type`, takes the string `"input_tokens"`. The second, `value`, is a number with a minimum of 0, so zero is within range and a negative number is below the allowed minimum. An object at the lowest permitted value looks like this:

```json
{
  "type": "input_tokens",
  "value": 0
}
```

Neither field is marked optional in the beta Messages API reference, so write both `type` and `value` when constructing a `BetaInputTokensClearAtLeast` object.